While moving a market-research tool to the latest version of the Claude Go SDK (v2, API version `2026-10-21`), a developer notices that oddly pluralized field names from their Managed Agents setup no longer match. The latest version drops a stray `s` from six field names in beta unions, the types that hold one of several variants:

| Old name | Latest name |
| --- | --- |
| `OfBetaManagedAgentsAgents` | `OfBetaManagedAgentsAgent` |
| `OfBetaManagedAgentsAdvisors` | `OfBetaManagedAgentsAdvisor` |
| `OfBetaManagedAgentsMultiagentSelfs` | `OfBetaManagedAgentsMultiagentSelf` |
| `OfBetaManagedAgentsAgentWithOverridess` | `OfBetaManagedAgentsAgentWithOverrides` |
| `OfBetaManagedAgentsModelConfigsEffortBetaManagedAgentsEffortLevel` | `OfBetaManagedAgentsModelConfigEffortBetaManagedAgentsEffortLevel` |
| `OfContainers` | `OfContainer` |

A blanket search and replace would go wrong on the last row. It applies to the beta unions, and `MessageCreateParamsContainerUnion` keeps `OfContainers`. The constructors named after the first two fields lose the `s` as well, and the other four fields have no constructor in v2.